While building a test runner for a photo editing app, a developer starts hand-writing one custom tool definition for clicking, another for typing, and a third for capturing the screen, each with its own schema.

Those definitions are unnecessary, because the computer use tool already supplies them. It is an Anthropic-defined client toolset: one entry in `tools` that expands into a group of member tools, which the developer's application executes. The `computer_toolset_20260801` entry gives Claude 17 members, among them `screenshot`, `left_click`, `type`, and `zoom`. With the Python SDK and Claude Opus 5.6, no beta header is needed:

```python
client = anthropic.Anthropic()

response = client.messages.create(
    model="claude-opus-5-6",
    max_tokens=1024,
    tools=[{"type": "computer_toolset_20260801"}],
    messages=[{"role": "user", "content": "Open the editor and crop the sample photo."}],
)
print(response)
```